The `prometheus` exporter is a choice for Claude Code metrics but not for its logs. Metrics can go to `otlp`, `prometheus`, `console`, or `none`, selected with `OTEL_METRICS_EXPORTER`. The list for logs is shorter, with `otlp`, `console`, or `none`, selected with `OTEL_LOGS_EXPORTER`. Neither selector is required. OpenTelemetry export itself has to be switched on, which is the job of `CLAUDE_CODE_ENABLE_TELEMETRY` set to `1`.

```bash
export CLAUDE_CODE_ENABLE_TELEMETRY=1
export OTEL_METRICS_EXPORTER=prometheus
export OTEL_LOGS_EXPORTER=console
```